A developer who wants to know which Claude Code automations suit a particular project, whether hooks, skills, MCP servers or something else, can have the codebase analyzed and receive recommendations fitted to it. The plugin built for this is Claude Code Setup, one of Anthropic's own plugins. It is published in the anthropics/claude-plugins-official repository on GitHub, under the path `plugins/claude-code-setup`.